**Questions about what goes into a letter drafted by the ip-legal cease-desist skill**

These answers concern send mode of the cease-desist skill, which drafts cease-and-desist letters (C&Ds) in the ip-legal plugin of Anthropic's claude-for-legal repository.

**Does the letter follow our house format?**
If the seed documents in the practice profile refer to a C&D template or enforcement playbook, the skill directs Claude to read it and match the structure.

**How are our rights presented?**
Step 1 asks, in a single batch, whether the right is a trademark, a copyright or both. A trademark may be registered at the USPTO, EUIPO, UKIPO or a national office, with a number and classes, or be common-law-only, with a first-use date and geographic scope. A copyright is either registered, with title, number and date, or unregistered. Registered rights are cited by number, while common-law rights get a first-use evidence paragraph.

**How is the accusation worded?**
The skill prefers "You sold product X on [URL] bearing the mark [Y] on [date]" to "You have been infringing our rights." Its reason is that "Adjectives tell on a thin record."

**What can we ask for?**
Step 4 asks what the client actually wants. The options are an end to the infringing use; a report of sales, profits and volumes as a damages baseline; destruction or recall of inventory; a monetary settlement; transfer or assignment of a domain, account, mark or copyright; a public correction; and written confirmation of compliance by a date.

**Which platform programs does it name for marketplace infringement?**
It lists Amazon Brand Registry (trademark and copyright takedown, counterfeit removal), Etsy IP Infringement reporting (trademark, copyright and patent forms), eBay VeRO (Verified Rights Owner program), Alibaba IPP (IP Protection Platform), TikTok Shop IP Protection, and Shopify DMCA / trademark reporting.